At platform.claude.com/docs/en/build-with-claude/prompt-engineering/claude-prompting-best-practices, the page "Prompting best practices" acts as Anthropic's living reference for prompting Claude. Anthropic names it as the place to start for two purposes. One is learning prompting techniques, all of which it covers, from clarity and examples to prompt chaining. The other is finding model-specific tuning guidance for Claude's latest models.